`ThinkingConfigParamOfEnabled(budgetTokens)` is the Anthropic Go SDK helper for budget-based thinking, where a Claude API request gives Claude's reasoning a token budget. Support depends on the model. It is removed on Fable 5/5.1/5.2, Mythos 5/5.1/5.2, Opus 4.7+ and Sonnet 5+, and sending it to any of them returns a 400. On Opus 4.6 and Sonnet 4.6 it is deprecated. All of these models should use adaptive thinking, in which Claude decides when and how much to think.